**Avoiding a round of corrections in Claude Code**

Corrections in Claude Code can often be avoided by giving Claude information it doesn't already have: where the problem is, how it shows up, and what result counts as fixed. The code also says nothing about which of two reasonable approaches you favor, so if the choice matters, state it at the start. Instead of "fix the login bug", a developer could send:

```text
users report login fails after the session times out. look at token refresh in src/auth/, write a failing test that reproduces it, then fix it
```

Location, symptom and finish line together make this a specific prompt.